A QA tester on a language-exchange app files the same bug for the third time: on Android, the list of people in the Zoom-powered call still shows a partner who left a minute ago. The developer assigned to it wants an approach that addresses this kind of problem rather than another patch.

The Android Video SDK design guidance in the partner-built Zoom plugin for Claude, part of Anthropic's knowledge-work-plugins GitHub repository, speaks to this directly: "Drive UI from SDK event streams to avoid stale participant state." Stale participant state means the screen shows information about participants that is out of date. In the plugin's architecture, the Zoom Video SDK for Android emits participant and media events that flow back to the Android UI layer. Following the guidance, the developer makes the participant list update from those event streams, so that what the screen shows follows what the SDK reports.